**Picking one field without reaching for `jq`**

Extracting a field from a Claude API response takes no second tool when the request is made with the `ant` CLI. A GJSON path handed to `--transform` narrows or reshapes the response before it prints. If the result is a string and the quotes are unwanted, `--raw-output` (or `-r`) removes them in the manner of `jq -r`.

```bash
ant beta:agents retrieve --agent-id agent_01... \
  --transform name --raw-output --format-error yaml
```

For error responses, the equivalent controls are `--format-error`, shown above on a beta agent command, and `--transform-error`.